To have Claude Code combine every admin-delivered settings source, the switch goes in the top-priority source the organization deploys, and also in the MDM profile of any machine that gets no server-managed settings. Placement matters because Claude Code looks for it only in the source that `"first-wins"` (the default, single-source mode) would pick, or in a higher-ranked source that sets it. The switch is `managedSourcesBehavior`, which requires v2.1.242 or later and should be turned on only if developers can't create or edit those managed sources locally.

```json
{
  "managedSourcesBehavior": "merge"
}
```